A two-person team behind a board-game rules assistant hasn't built an alert handler yet and asks whether a human would hear anything if their encryption key or their own storage bucket ran into trouble.

Usually, yes. Alongside the events of organization webhooks (beta, Claude API), Anthropic usually sends email when a customer-managed encryption key or a customer-owned storage bucket fails or recovers. The recipients are organization members who can manage encryption keys, such as those with the `admin` role. The bucket emails don't require the organization to have a key.

A key failure email names workspaces that the key management service (KMS) recently refused, but the list might be incomplete. To get the full set of workspaces that use the key, list workspaces with `include_default=true` and match the key's ID in `external_key_id`. Key emails might also be missed when keys at several organizations fail at about the same time.